Plain lookup and extraction can go to a very inexpensive helper, while delegated work that involves weighing what was found may need a stronger one. In Claude Managed Agents (beta), both cases are met by a smaller current-generation model on a worker agent that the coordinator (the delegating agent) lists in its roster. Claude Haiku 5.5 is the starting point, and Claude Sonnet 5.6 is the option when more judgment is needed. Keep the worker's `system` prompt narrow and leave off any tool it does not need.